**I built my Claude connector from the lazy-authentication Express example and I'm now switching to our real identity provider. Should I leave the `/authorize` and `/token` routes in place as a fallback?**

Delete them. The example Express server, a single TypeScript `src/index.ts` file, doubles as its own authorization server, and its `/authorize` and `/token` handlers are stubs. That arrangement is why its protected resource metadata, the document that tells Claude who issues tokens for the MCP endpoint, contains `authorization_servers: [BASE_URL]`.

Once you point `authorization_servers` at your real issuer, remove those stub handlers. Claude finds the `/authorize` and `/token` endpoints by fetching the RFC 8414 metadata of the authorization server listed in that field.